**Q: Am I right that the Swagger Contract Testing plugin can scaffold Drift tests from AsyncAPI specs as well as OpenAPI ones?**

Yes, each format has its own skill. In the Swagger Contract Testing plugin on the Claude marketplace, openapi-parser parses complex OpenAPI specs, while asyncapi-parser parses AsyncAPI 3.x specs. Both skills generate Drift test cases from the spec they read, and both are meant for moments when a user wants to generate, write or scaffold Drift tests. Drift here refers to the Drift CLI, the tool that the plugin's separate drift-testing skill uses to verify API implementations against OpenAPI specifications.